A security reviewer auditing a team's Claude Code setup asks which background programs can see its credentials through their environment variables. She is thinking of the helpers Claude Code starts without anyone typing a command.

Claude Code 2.1.325 made two changes that answer her. First, the programs that the sandbox starts for its own use, such as its network bridge, now run without Claude Code's sign-in tokens and API keys in their environment. Second, ripgrep, local git commands and the sandbox runtime's own helper programs run without the passphrase of the mTLS client key in their environment. The first change concerns tokens and API keys; the second concerns only that passphrase.